**We gave our Helm MCP tunnel install in Claude Enterprise the name `crm-tunnel`. In the CA fingerprint command I only changed the `-n` flag. Is that all?**

You have one more edit. The default name `mcp-tunnel` shows up twice in that command, once as the namespace (`-n mcp-tunnel`) and once as the secret (`get secret mcp-tunnel`). An install with another install name uses that name in place of `mcp-tunnel`, so both change:

```bash
kubectl -n crm-tunnel get secret crm-tunnel -o jsonpath='{.data.ca\.crt}' | base64 -d |
  openssl x509 -noout -fingerprint -sha256 | cut -d= -f2 | tr -d : | tr A-F a-f
```

This prints the certificate authority (CA) fingerprint on release 3.0.0 or later, for an install without your own server certificate. Earlier releases get it from your Anthropic account team.